**A self-hosted runner machine without the GitHub CLI**

A macOS or Linux machine acting as a Claude Code self-hosted runner may lack the GitHub CLI. If its sessions use Anthropic-managed git, they can still make REST API calls, because the October 1, 2026 release, version 2.1.287, supplied a substitute for that case. The substitute is a built-in `gh api`, and its scope is limited to REST.